**`anthropic_beta_agent`: what does the `write` tool config expose?**

It exposes two read-only attributes. In the Anthropic Terraform provider, `anthropic_beta_agent` is the data source that retrieves a Managed Agents agent, and its `tools.agent_toolset_20260401.configs.write` block contains `enabled`, a Boolean, and `permission_policy`, a nested object giving the permission policy for tool execution. That policy has three nested options of its own: `always_allow`, `always_ask` and `auto`.

The `write` block is smaller than the neighbouring `configs.web_search` block, which has the same two attributes plus `allowed_domains`, `blocked_domains` and `user_location`.